**Making an Agent Skill work beyond one request**

**Q:** I saved a query that worked into my Agent Skill: join `orders` to `customers` on `customer_id`, filter where `region = 'EMEA'`, sum `amount`. How do I make it useful for other questions?

**A:** Favor procedures over declarations. A skill should teach the agent how to approach a class of problems, not what to produce for one instance. Your version helps only with that exact task. A reusable method works for any analytical query:

```markdown
1. Read the schema from `references/schema.yaml` to find relevant tables
2. Join tables using the `_id` foreign key convention
3. Apply any filters from the user's request as WHERE clauses
4. Aggregate numeric columns as needed and format as a markdown table
```

The tables come from the schema and the filters come from the request, so neither is fixed in the skill.